Because a verifier that reads a solver's reasoning tends to agree with it, the reasoning should be removed before any check of a competition proof begins. What the checker receives is a fresh context holding the cleaned proof and none of the thinking behind it. Anthropic's math-olympiad skill, in the anthropics/claude-plugins-official repository, makes this claim and places the rule first among its "five things that change outcomes".